A weekly report on new papers in one's field, produced by an agent, is one of the things a life scientist can set up with Claude. Two others are a workspace in which Claude knows the scientist's research without being told again, and a five-task benchmark for judging whether a new model handles that scientist's work better. All three are built during the beta Claude Academy course "AI Fluency for Scientists."